Reported but never rated: that is how claude.ai Security posture handles a control (an item on its list of settings and practices) that lacks a recommended value. With no target to measure against, neither a check nor a person produces a pass or a fail. The term for this kind is information-only control, which sets it apart from automatic and manual controls. One example has the identifier `allowed_invite_domains`.